# Decision guide: choosing an `alwaysLoad` value for an MCP server in Claude Code

Claude Code connects to external tools through Model Context Protocol (MCP) servers. By default it uses tool search, which defers MCP tools and discovers them on demand. Tool search applies on Claude Opus 4, Claude Sonnet 4, Claude Haiku 4.5 and later models, or Opus 4.5, Sonnet 4.5, Haiku 4.5 and later on Google Cloud's Agent Platform. The `alwaysLoad` field in a server's configuration adjusts deferral for that one server, and every server type accepts it.

**Choose `true` when Claude needs the server's tools on every turn.** The tools go into context with no search step, whatever value the `ENABLE_TOOL_SEARCH` environment variable has. Reserve this for a small number of tools, because each tool loaded upfront uses context that the conversation could have had. One exception exists on v2.1.285 or later: a tool whose author set `"anthropic/alwaysLoad": false` in its `_meta` object stays deferred if the server is passed with `--mcp-config`, supplied by an Agent SDK application, or provided by a plugin.

**Choose `false` when you want every tool from the server behind tool search.** This overrides the server's author: tools marked with `"anthropic/alwaysLoad": true` in `_meta` are deferred along with the rest. The `false` value requires Claude Code v2.1.287 or later.

**Omit the field when the author's choices suit you.** Tools that the author marked to load upfront then do load upfront.

| Your need | Server entry |
| :- | :- |
| A few tools visible without a search step | `"alwaysLoad": true` |
| All of the server's tools deferred, including author-marked ones | `"alwaysLoad": false` (v2.1.287 or later) |
| Author-marked tools loaded upfront | No `alwaysLoad` field |